# How to open Claude's Microsoft 365 connector to a pilot group

After your Microsoft Entra tenant (your organization in Microsoft Entra) approves Claude's Microsoft 365 connector, a Microsoft Entra administrator can choose which people may connect. The connector appears in Entra as two apps, **M365 MCP Server for Claude** and **M365 MCP Client for Claude**, and both need the same change.

## Restrict access

1. Sign in to the Microsoft Entra admin center at https://entra.microsoft.com and open **Enterprise applications**.
2. Select **M365 MCP Server for Claude**. Remove the application type filter if the app is missing from the list.
3. Under **Users and groups**, add the people or groups who can connect.
4. Open **Properties** and switch **Assignment required?** to **Yes**.
5. Repeat steps 3 and 4 for **M365 MCP Client for Claude**, using identical people and groups.

## Try it before you announce it

You can run this test yourself or ask a member of the pilot group to run it.

1. Connect a work or school account to the connector.
2. Start a new conversation in Claude and select **+**.
3. Find **Microsoft 365** under **Connectors** or **Plugins** and turn it on.
4. Ask Claude to find a document that you know is in SharePoint, then compare its answer with what SharePoint shows.

## End the pilot

When everyone in the tenant should be able to connect again, set **Assignment required?** to **No** on the server app and on the client app.